Hana generates request bodies from a Go service, and her serializer is inconsistent about empty settings: sometimes it omits them, sometimes it writes null, sometimes an empty object. She worries that Claude's desktop actions will differ from one request to the next, and she has started spelling out a setting for every action.

For the computer toolset (`computer_toolset_20260801`) in Claude's beta Messages API, that effort is unnecessary. The optional `configs` field is sparse: it holds overrides per member, keyed by the member's name, and any member whose key is missing uses its defaults. Leaving `configs` out, sending null and sending `{}` all mean the same thing, so these three JSON entries are equivalent:

```json
{"type": "computer_toolset_20260801"}
```

```json
{"type": "computer_toolset_20260801", "configs": null}
```

```json
{"type": "computer_toolset_20260801", "configs": {}}
```

Hana needs a key only for a member that she wants to change.